A billing dashboard for a real-estate listing writer estimates reused-prompt costs by multiplying every model's input price by 0.1. The numbers matched on Claude Opus 5 and drifted once Claude Sonnet 5.6 was added.

The constant is the bug. With prompt caching, the price of a cache read (input served from the cache) is a share of the base input price, and the share depends on the model:

- 2.5%: Claude Fable 5.2, Claude Mythos 5.2, Claude Fable 5.1, Claude Mythos 5.1
- 5%: Claude Opus 5.6, Claude Opus 5.5, Claude Sonnet 5.6, Claude Sonnet 5.5
- 10%: other models, such as Claude Opus 5

Claude Opus 5 reads cost 10% of $5, or $0.50 per million tokens. Claude Sonnet 5.6 reads cost 5% of $2, or $0.10. The dashboard needs a per-model rate.